An NDA term can end up working as a license to use the disclosing party's confidential information for any purpose, which is the risk of an overly broad residuals clause. The preferred response is to resist the clause. Where one is required, it should grant no intellectual property license, explicitly leave out trade secrets and patentable information, and reach only general ideas, concepts, know-how or techniques that people with authorized access retain in unaided memory. Anthropic's knowledge-work-plugins repository records this as a standard position in the `triage-nda` skill of its Legal plugin.